Two teams at an online retailer compared their workspaces and noticed that the same group of limits named different sets of models. A third oddity was that several entries named no models whatsoever, and the developer writing the comparison suspected missing data.

Both results are expected from the Claude API's List Workspace Rate Limits endpoint (`GET /v1/organizations/workspaces/{workspace_id}/rate_limits`, beta). Each entry has a `models` field listing the model names that the entry's limits apply to, aliases included. The list covers the models that this workspace has access to, which is why it can differ from one workspace to another.

The field is filled only for model groups. When `group.type` is not `"model_group"`, `models` is `null`, so her code must handle that case. To look at model groups alone, she can add the query parameter `group_type=model_group`, and she should read `models` for each workspace instead of reusing one team's list.